**Q: If I leave `ArchiveVault` and `DeleteVault` out of a policy, are the credentials in our vaults safe from being removed? Claude Platform on AWS.**

Not if the policy includes `UpdateVault`. The two actions you left out protect only the vault as a whole: `ArchiveVault` governs `POST /v1/vaults/{id}/archive`, and `DeleteVault` governs `DELETE /v1/vaults/{id}`. Every write to a credential stored in a Claude Managed Agents vault falls under the AWS IAM action `UpdateVault`:

```text
POST   /v1/vaults/{id}/credentials
POST   /v1/vaults/{id}/credentials/{id}
POST   /v1/vaults/{id}/credentials/{id}/archive
DELETE /v1/vaults/{id}/credentials/{id}
```

A principal with `UpdateVault` can archive or delete individual credentials while having no right to archive or delete the vault that holds them.